Placing several formulas on one shared graph and drawing a formula in x and y as a three-dimensional surface are two abilities described for the same Claude plugin. Someone who wants to see two curves side by side can have them plotted together, and someone with an expression in both x and y can have it shown in 3D. Both features are listed for Graphing Calculator, a plugin in the Claude marketplace.